A form-builder product reuses its internal schemas as the `response_format` schema when asking Claude, through an official OpenAI SDK, to draft forms. The schemas include a custom `x-order` keyword for field order. After a move to a model later than Claude 5.5, requests fail with a 400 error.

In Claude's OpenAI SDK compatibility layer, a `response_format` schema can't contain a keyword outside JSON Schema, except on Claude 5.5 and earlier models. The developer should strip `x-order` and similar keywords before sending.

The `nullable` keyword is the exception. The layer accepts it on strings, numbers, booleans, arrays and enums. It returns a 400 error when `nullable` appears on an object, next to `anyOf`, `allOf` or `$ref`, or inside `allOf`. A nullable phone-number string can stay, while `nullable` on an address object has to be removed.